An operations engineer at a retailer already keeps service passwords in AWS Secrets Manager. She was about to write a script that copies them into every Claude Code session at startup.

The secrets file of the self-hosted Agent Proxy makes the script unnecessary. It is a YAML file on the proxy's machine, and each entry states two things: the hosts that the secret may go to, and where the proxy reads the secret. That location can be a file, an environment variable, AWS Secrets Manager, or Google Cloud Secret Manager, among others. The proxy reads the secret itself and adds it to a session's request.

For the inventory service, she writes one entry that names its host and points at AWS Secrets Manager. She leaves Anthropic hosts out of `allowed_hosts`, since including one is a case where the secret is sent to Anthropic.